# Briefing: unknown and ambiguous values in Claude API user profiles

Client code that reads user profiles, the Claude API's records of a platform's end customers, meets values that may be new to it or that do not reveal their cause. This briefing covers four cases.

**An unfamiliar enforcement status.** `UserProfileEnforcementStatus` is Anthropic's enforcement status of a profile. Its documented values are `unrestricted`, `pending`, `restricted` and `banned`, and more may be added. The rule for an unrecognized value is to read it as `restricted`:

```python
KNOWN = {"unrestricted", "pending", "restricted", "banned"}

def read_enforcement_status(value):
    return value if value in KNOWN else "restricted"
```

**An unfamiliar program key.** The rule is different in `UserProfilePrograms`, the object that reports a profile's standing in each program. Programs are sets of capabilities or exemptions that Anthropic approves for the entity a profile represents. Because Anthropic may add new ones, an unrecognized key is ignored and not mapped to a fallback value.

**A program that reads `null`.** This value does not prove that the profile lacks a status in the program. Having no status is one cause, but `null` also appears when the caller's organization is not entitled to read programs, and when the particular response does not report that program. Every program is reported when the profile is retrieved with `GET /v1/user_profiles/{user_profile_id}`.

**A billing refusal with no reason.** The error code `user_profile_not_billable`, returned with HTTP status 403, says that the user profile on the request cannot be billed. The response carries no narrower error code and does not explain why, so a client has no cause to report from it beyond that fact.